**Can I see what developers typed in Claude Code telemetry? I only get lengths.**

Length-only is the default: Claude Code's OpenTelemetry export does not collect user prompt content until you ask for it. To include the text, set this variable:

```bash
export OTEL_LOG_USER_PROMPTS=1
```

Once it is on, `user_prompt` events carry the prompt text in two attributes, `prompt` and `prompt_text`. Any collector rule that drops or masks the text by attribute name has to name both, or one copy gets through. There is a third location when tracing is turned on: the `claude_code.interaction` span holds the prompt text in its own `user_prompt` attribute.